`claude_plugin_served_version_updated` is the Compliance API Activity Feed event for a change in a plugin's served version, meaning the version that members of a Claude Enterprise organization receive. Rollbacks and promotions both change the served version and therefore both produce it. In the Plugins API, the served version is chosen with `POST /v1/organizations/plugins/{plugin_id}`; a request that changes nothing records no event.